**Q: Which access bundles can a Claude Tag channel manager edit, and which are off limits?**

An access bundle holds things like the credentials and plugins Claude uses in a Slack channel. A channel manager, a role on the Enterprise plan, can work in two kinds: the bundle Claude created for the channel, and any bundle the manager created for it. In those, they can add, rotate, test, and remove credentials and turn plugins on or off. If the channel has no bundle yet, they can create one.

Off limits are bundles that an Owner or a Claude Tag admin created, and bundles that other channels share. Credentials that use Claude's own identity (mutual TLS, AWS or GCP service identity, and IAP) are also an exception: managers can delete them but can't add, change, or rotate them.